**Why a local session's start time can move**

The start time reported for a Claude Compliance API local session isn't necessarily the moment the session began. Calls older than the child organization's retention boundary drop out of the record, so for a session with activity on both sides of that boundary, the reported time belongs to the earliest inference call that remains. That time falls strictly later than the boundary and never equals it. The field carrying this RFC 3339 UTC timestamp is `created_at`.